# Worked example: a Q1 2025 Transaction Ledger, delivered and analyzed

A user of the TRES Finance plugin for Claude Code asks for a Transaction Ledger for Q1 2025 and a summary of its contents. The plugin's tres-report-create skill directs Claude as follows.

**Confirming.** The report type, and the date range where one is required, must be confirmed before anything is triggered. The user named no currency or file format, so the defaults apply: `currency` is `"usd"` and `outputFormat` is `"CSV"`. The skill only reads and exports, so no mutation that changes platform data may be run.

**Setting expectations.** Small reports finish in seconds, but those with many assets, wide date ranges or a large organization can take minutes to hours. Claude is to mention this early.

**Handing over the file.** When the report reaches `DONE`, its `link` field holds a presigned URL. That URL is long and full of credentials, so it is never pasted raw. It goes behind short anchor text, with a note that it expires after about 24 hours:

```markdown
[Click here to download your report](<the full presigned link>)
```

**Analyzing.** Since the user wants a summary, the optional Step 3 applies:

```python
import pandas as pd, requests
from io import BytesIO

resp = requests.get("<presigned_url>")
resp.raise_for_status()
df = pd.read_csv(BytesIO(resp.content))
print(df.shape, list(df.columns))
print(df.head())
print(df.dtypes)
```

After `df.head()` and `df.dtypes`, the requested work uses `groupby`, `value_counts`, `describe` or `pivot_table`. Money is written with `f"${value:,.2f}"`, and large frames are summarized instead of printed row by row. Any transaction hash, address or report ID that appears is shown in full, never shortened. Deeper per-report guidance comes from the tres-report-analyzer skill.